**Need the exact toolset JSON for Claude Managed Agents: auto permissions, no web access tools. Where does it sit?**

It is one entry in the `tools` array of the agent that you create with `POST /v1/agents` under the `managed-agents-2026-04-01` beta:

```json
"tools": [
  {
    "type": "agent_toolset_20260401",
    "default_config": { "permission_policy": { "type": "auto" } },
    "configs": [
      { "name": "web_fetch", "enabled": false },
      { "name": "web_search", "enabled": false }
    ]
  }
]
```

The policy goes in `default_config`, and the two web tools are turned off by name in `configs`. Keep in mind that `auto` lets a call pause for your approval. Answer `deny` if nobody is watching the run, and never approve every paused call with `allow`. Flip a web tool's `enabled` to `true` only when the job as described needs the web.